To find out whether a Claude problem is a confirmed incident, how wide it reaches, what it affects, and how far the fix has progressed, a user can consult a page that is updated in real time for every active incident. It covers actual technical problems and leaves out capacity issues, which count as normal load management. That page is status.claude.com.